Trust, security and human-in-the-loop requirements all raise the matter of what part tool annotations (hints like `destructiveHint` or `openWorldHint`) should play in the Model Context Protocol. How the annotations ought to interact with those requirements is listed as an open question by the MCP Tool Annotations Interest Group in its charter. That group studies the role of annotations in enabling safe, usable agentic systems, and it delivers recommendations to Working Groups or SEP authors instead of binding decisions.